**Q: I've assumed SharedArrayBuffer in Zoom's Web SDKs only matters for virtual backgrounds. We don't use those, so can we skip it?**

Skipping it costs more than virtual backgrounds. The HD Video Resolution guide in the partner-built Zoom plugin, part of Anthropic's knowledge-work-plugins repository, lists four features that require SharedArrayBuffer (SAB): sending 720p video, Virtual Background, gallery view with multiple videos, and background noise suppression. Without SAB, the maximum sending resolution is 360p, rendering is limited to a single video, and neither virtual background nor background noise suppression is available. If your app needs to send 720p, show several participants at once, or suppress background noise, it needs SAB even with virtual backgrounds unused.